Briefing for administrators: what Security Center is and what it is not

Status. According to Anthropic's Claude changelog, Security Center is now generally available on Claude Enterprise. The feature lets an organization see the standing of its security settings on a single page.

What it offers. Security Center evaluates security controls, and a control can pass or fail. A failure comes with two pieces of information: the reason the control matters and the place where the setting can be changed. An administrator looking at a failed control thus has both an explanation and a destination.

What it rests on. Anthropic states that Security Center is guidance, and that the guidance is based on Anthropic's configuration best practices.

What it does not provide. Security Center is not a certification. It is also not a guarantee of compliance with any law or standard. The illustration in Anthropic's announcement shows an organization settings page with a user inventory and 13 of 16 security controls passed. A count like that describes results against Anthropic's guidance, and even a full set of passes would not amount to a certification or a compliance guarantee.

One default to know. For HIPAA-ready organizations, Security Center is off by default, so general availability on Claude Enterprise does not mean it starts switched on for them.